**`ant` CLI: when do I need `--beta` for EFS storage?**

*Using `ant` for Enterprise Frontier Safeguards customer-owned storage. Do any commands need the beta flag typed in manually?*

Yes, the workspace commands that set `inference_data_privacy`, such as attaching your bucket to a workspace or detaching it. The CLI doesn't add the beta header for Enterprise Frontier Safeguards (EFS, in beta) on those, so include the flag and value in the command:

```bash
--beta efs-2026-10-01
```

External Storage requests, which act on Anthropic's record of your bucket in the Admin API, are different: there `ant` sends `anthropic-beta: efs-2026-10-01` without being asked. In both cases the CLI supplies your credential and the `anthropic-version` header, so you don't type those.